`error.details.error_code` is the response body field that holds the specific error code when the Claude API's Get Skill Version endpoint (`GET /v1/skills/{skill_id}/versions/{version}`) fails with one of its listed errors. The value sits under `error`, then `details`, then `error_code`. Listed values for this endpoint are `organization_on_hold` and `claude_code_key_creator_not_member`, each with HTTP status 400.